**Finance asked whether the batch discount on Claude covers only the prompts we send or the generated text too. What do I tell them?**

Both are covered. All usage that goes through the Message Batches API is charged at 50 percent of standard API prices, so batching a request halves its cost. Each model has two batch rates, one for input and one for output, quoted in dollars per MTok, meaning per million tokens. Claude Opus 5.6, for instance, is $2 / MTok for batch input and $10 / MTok for batch output, and those figures are already the discounted ones.

What you give up is immediacy: batches are processed asynchronously, with most finishing in less than 1 hour.